**Following a legacy MCP task from start to result**

On a legacy-era MCP connection (one predating revision 2026-07-28), the MCP Inspector fills its **Tasks** tab from `tasks/list` and checks progress by polling `tasks/get`. The finished payload needs a separate request, a `tasks/result` call that blocks. Stopping a task through the **Cancel** button produces `tasks/cancel`. To get a tool call into this flow, enable the **Run as task** control before you run the tool.